The cube-solver skill is part of the Cube Solver plugin in the Claude marketplace. Its description says to use it when someone has a mixed-up 3x3 puzzle cube, "the toy with six colors that turns," and wants to get it solved. The skill is meant to work from any of three starting points: photos of the cube's sides, the colors typed out, or the turns that mixed it.